Checking whether spans are reaching an Anthropic OpenTelemetry destination means reading three values. A null `last_success_at` shows that no delivery has succeeded yet, while otherwise it holds the time of the latest success. Null in `last_error` and `last_error_at` shows that nothing has failed so far, and after a failure they hold its message and time. All three are read-only and sit in the `delivery_health.traces` block of the Anthropic Terraform provider's `anthropic_telemetry_destination` resource.